**Q: I believe marking an MCPB install setting as required blocks installation until it's filled in. True? And can I also pre-fill values or bound a number?**

True on the first point, and yes to both others. In an MCPB v0.4 manifest, entries in `user_config` are the settings a user supplies when installing a bundled MCP server. `required` set to `true` blocks the install until the field is filled. `default` pre-fills a value and supports `${HOME}`, as in `"${HOME}/Documents"`. `min` and `max` set numeric bounds for `type: "number"`. Setting `multiple` to `true` lets the user enter several values as an array. All of these are optional.

```json
"maxResults": {
  "type": "number",
  "title": "Max results",
  "description": "Maximum items returned per query.",
  "default": 50,
  "min": 1,
  "max": 500
}
```